**Got a working curl for listing Compliance API local sessions created since a date? What comes back?**

This request lists a Claude Enterprise organization's local sessions (those on users' machines) created on or after July 1, 2026:

```bash
curl -G "https://api.anthropic.com/v1/compliance/apps/sessions/local" \
  -H "x-api-key: $ANTHROPIC_COMPLIANCE_ACCESS_KEY" \
  -H "anthropic-version: 2026-10-21" \
  --data-urlencode "created_at.gte=2026-07-01T00:00:00Z" \
  --data-urlencode "limit=100"
```

The Compliance Access Key needs the `read:compliance_user_data` scope. The response contains a `next_page` pagination token and a `data` array. Every object in that array has `type` set to `"compliance_local_session"`, along with `id`, `organization_uuid`, `workspace_id`, `product_surface`, `created_at`, `updated_at`, and `tags`. It also has a `user` object holding `id` and `email_address`.